**Single-branch clone, no `origin/HEAD`, and `/security-review` in Claude Code won't start. Fix?**

`/security-review` diffs your branch against `origin/HEAD`, the local ref recording the remote's default branch. You create it by naming that branch:

```bash
git remote set-head origin <default-branch>
```

This command works whenever the local tracking ref `origin/<default-branch>` exists. When it doesn't exist, as in single-branch clones, fetch the branch first and then rerun set-head:

```bash
git remote set-branches --add origin <branch>
git fetch origin
git remote set-head origin <default-branch>
```

With the ref in place, rerun `/security-review`.